**Q: Style guide is configured. What does brand-review check?**

With brand guidelines configured, the `brand-review` skill in Anthropic's Marketing plugin (anthropics/knowledge-work-plugins) evaluates content on four dimensions. Voice and Tone compares the writing with the brand's defined voice attributes. Terminology and Language looks at preferred terms, "avoid" terms, jargon level and product names. Messaging Pillars tests alignment with the brand's key themes, value propositions and positioning. Style Guide Compliance covers grammar, punctuation, formatting, numbers, dates and acronyms. These four apply when guidelines exist; without them, the skill uses a generic review of clarity, consistency and professionalism instead.